**Spend limits in Claude Enterprise: a three-level hierarchy**

Claude Enterprise plans control spending through a hierarchy of three levels, each with a different scope.

| Level | Scope | Who sets it |
|---|---|---|
| 1. Organization | The entire Claude Enterprise org | Primary Owner or Owner |
| 2. Group controls | Groups with role-based access controls (RBAC) | Primary Owner or Owner |
| 3. Individual | A specific user | Primary Owner or Owner |

The same two roles set all three levels, so a request to change one person's limit goes to the Primary Owner or an Owner, just as a request to change the company-wide limit does. The settings are managed in Organization settings → Usage.

The limits cascade downward. A user can never exceed the organization-level limit, whatever has been allowed to that user or to the user's group. The organization figure therefore acts as the hard ceiling for spend controls.

That ceiling also has the widest consequence. Once the organization limit is hit, all accounts lose access to Claude Enterprise. Anthropic's recommendation is to implement limits at all three levels and to choose the organization amount carefully.

The hierarchy deserves a review when an organization moves from the retiring Standard and Premium seats to the single Claude Enterprise seat, whose usage is billed at API sticker price. Existing limits carry over, but their meaning widens. An organization limit of $10,000 that covered only usage credits stays at $10,000 and now applies to all consumption. Group and individual limits likewise stay in place and count all usage. Admins may want to raise a low organization cap before the migration date.